**Q: Just checking my understanding before a team meeting: if the clinical-trial-protocol skill lands on NSR for our device, it says we need IRB approval but not FDA IDE approval?**

A: That matches the skill's wording. In the IDE risk determination (Step 2A.4) of the clinical-trial-protocol skill in the anthropics/healthcare repository, a Non-Significant Risk (NSR) determination means IRB (institutional review board) approval only. A Significant Risk (SR) determination requires two approvals: FDA IDE (Investigational Device Exemption) approval and IRB approval. IRB approval is therefore needed either way. Before your meeting, note the README's disclaimer: the tool's output is a preliminary protocol, is not an official FDA or IRB determination or approval, and does not substitute for FDA Pre-Submission meetings or legal review.